The office manager of a small landscaping firm is choosing a way for staff to record their hours through Claude. Before she recommends anything, the owner asks her one thing: has anyone checked who made it?

For Toggl Time Tracker, the Claude marketplace plugin that tracks time and pulls reports from Toggl Track, the answer appears on its listing page. The field labeled "Developer tier" reads "Verified". The page also explains the label: "Verified plugins come from developers whose identity Anthropic has verified."

She can tell the owner that Toggl Time Tracker carries the Verified tier, and that what Anthropic verified, according to that explanation, is the identity of the developer. If the owner wants to see it himself, the tier is shown at https://claude.com/marketplace/plugins/toggl-time-tracker, along with a "Learn more" link about the label.